**`runtimeHint` and Cargo packages in the MCP Registry**

`runtimeHint` is deliberately absent from the MCP Registry's example `server.json` for a Cargo (Rust) package. Other package types have a runner that is called on each invocation: `npx` for npm, `uvx` for PyPI, and `dnx` for NuGet (.NET 10 SDK Preview 6+). Cargo has no counterpart, because a crate is installed once with `cargo install` and then executed by binary name. The registry is in preview. The example's package entry reads:

```json
{
  "registryType": "cargo",
  "identifier": "widget-mcp",
  "version": "0.3.0",
  "transport": {
    "type": "stdio"
  }
}
```